To tell the Claude API which member to remove from an organization, a request puts that person's User ID into the URL path. An ID such as `user_01WxYzAbCdEfGhJkMnPqRsTu` produces the call `DELETE /v1/organizations/users/user_01WxYzAbCdEfGhJkMnPqRsTu`. That final segment is the string path parameter named `user_id`, and the beta Remove User endpoint (`DELETE /v1/organizations/users/{user_id}`) has no other path parameter.